Tomás wrote his own request-signing class for a C# app that calls Claude on Amazon Bedrock. After a package update, prompts in plain English still worked, but prompts with Spanish accents were rejected for a bad signature.

The cause is version 1.1.2 (2026-12-09) of the Anthropic C# SDK's Anthropic.Bedrock package. That release reduced memory allocation for large image and PDF requests. As part of the change, request bodies stopped escaping `+`, `<`, `>`, `&`, `'`, backticks and most non-ASCII text as `\uXXXX`. The JSON means the same as before, but a custom `IAnthropicBedrockCredentials` implementation now sees non-ASCII UTF-8 bytes. If it hashes the body as ASCII text, requests with such characters get a wrong signature. Tomás needs to change his class so that it no longer treats the body as ASCII text when it hashes it.